The `/agents` command in Claude Code prints a reminder to ask Claude or to edit the subagent directories, `.claude/agents/` and `~/.claude/agents/`, directly. Its behavior depends on the version. On Claude Code v2.1.197 and earlier, `/agents` opens an interactive wizard instead. That wizard has two tabs: **Running**, which lists live subagents, and **Library**, which is used for creating, editing, and deleting them.